**`requires_action` on a Managed Agents turn span**

`requires_action` is the stop reason that ends an `anthropic.session.turn` OpenTelemetry span when the model in a Claude Managed Agents session asks to use a custom tool. The Anthropic SDK's session tool runner then runs that tool in your application. For a tool named `list_issues`, the run is recorded as the span `anthropic.custom_tool_use list_issues`. The runner sends the result by calling `sessions.events.send`, and a new `anthropic.session.turn` span starts with that tool result.